**Q: I mostly use Push and Move, and only a little Live. I'm guessing the Ableton Knowledge plugin can only search the Live manual?**

It goes further than Live. Ableton Knowledge, the experimental Claude marketplace plugin made by Ableton, has four tools for searching manuals, and both of your main products are among them:

- `search_live_manual`
- `search_push_manual`
- `search_move_manual`
- `search_note_manual`

The names correspond to Ableton Live, Push, Move and Note. Product manuals are one of several kinds of material that Claude searches through the plugin. Because it is a prototype, its listing advises checking important information against official documentation.